**Q: We've been doing AI impact assessments by hand for a while now. If I let the AI Governance Legal plugin for Claude run one, what steps would I be getting?**

The skill for this is `aia-generation`, where AIA stands for AI impact assessment. Its assessment has five parts:

1. Structured intake.
2. Risk analysis.
3. Regulatory classification, done for each regime in scope.
4. A policy consistency diff.
5. A recommendation with conditions.

Classification is per regime, so each regime in scope gets its own classification. The assessment also goes beyond analysis, since `aia-generation` includes a recommendation and the conditions attached to it.